An MCP (Model Context Protocol) tool result could once place only a string-keyed object in its structured output field, which was typed in TypeScript as `structuredContent?: { [key: string]: unknown };`. Removing that object-only limit meant changing the declaration to `structuredContent?: unknown;`. That change comes from SEP-2106, a Standards Track proposal created 2026-01-06 whose status is Final. Typed consumers are affected at the source level: TypeScript forbids property access on `unknown` without a narrowing guard, so code that read a property straight from `structuredContent` stops type-checking.